Unrelated lookups, such as the weather in one city and the time in another, can be requested together instead of one per turn. To encourage that on Claude 4 and later models, tell the model to invoke tools simultaneously whenever the operations are independent:

```text
For maximum efficiency, whenever you need to perform multiple independent operations, invoke all relevant tools simultaneously rather than sequentially.
```

This text belongs in the system prompt. It increases the likelihood of parallel tool use, the Claude API term for multiple tool calls in one response.